One runaway subagent can be stopped while its siblings and the coordinator keep working in a Claude Managed Agents (beta) multiagent session. The client identifies that subagent's thread in the `session_thread_id` field of a `user.interrupt` event, shown here with the Python SDK:

```python
client.beta.sessions.events.send(
    session.id,
    events=[{"type": "user.interrupt", "session_thread_id": thread_id}],
)
```

Without that field, the event reaches the primary thread and all other threads that have not been archived. Sessions with dynamic workflows enabled apply distinct rules to open runs and the threads inside them.